**I've always put `scope`, `state` and `redirect_uri` on the authorize URL. Do I repeat them there after pushing the request to Claude's sign-in server?**

No. Those values already went to `auth.claude.com` in the pushed authorization request, which returned a `request_uri`. The query on `https://auth.claude.com/oauth/authorize` then holds two parameters only, `client_id` and `request_uri`. Answer the user's click on the sign-in button with a 302 redirect to that URL. In Python:

```python
from urllib.parse import urlencode

AUTH = "https://auth.claude.com"

def authorize_url(par: dict) -> str:
    query = urlencode({"client_id": CLIENT_ID, "request_uri": par["request_uri"]})
    return f"{AUTH}/oauth/authorize?{query}"
```

The `par` dict holds what you saved from the successful push. Redirect only after success, and note that the `request_uri` lasts 600 seconds. Signing in with Claude is currently a Beta Service.